**Q: I'm an organization owner in Claude Enterprise. I assumed owners could make any admin key, but can I create one with `read:analytics`?**

Not in claude.ai with that role. Two roles in a Claude Enterprise organization can create an Enterprise Admin API key, primary owner and organization owner, and they have different limits on scopes, the permissions a key carries. The primary owner may choose any scope. An organization owner is limited to Compliance API scopes, and only on a key for their own organization. For your organization's `read:analytics` key, ask the primary owner to create it. Anyone holding neither role can't create an Enterprise Admin API key in the organization.